**Does a newer release cancel old leaks?**

No. Installing a later version of self-hosted Claude Managed Agents leaves previously exposed secrets valid, and only replacing them ends their use. Some of that cleanup can happen ahead of the upgrade. Check whether a worker of yours carries the server API key as an environment variable, whether your own workers run the `srt` sandboxing script, and whether anyone typed an environment key where an ID belonged in the `cma-server-admin` command.